The label "grader disagreement" is applied during failure categorization in `/claude-api hillclimb`, when tuning of a Claude-powered app has stalled against a fixed eval. Two signs earn it. One is an output that looks correct to the person reading it yet is marked wrong by the grader. The other is a prompt and a rubric that ask for different things. The repair is made to the grader, not through a further content round, and every variant is then re-graded from its stored outputs.